# Handover memo: federation rules that need an organization admin's attention

To the incoming admin of our Anthropic organization,

Our workloads authenticate to Claude Platform through Workload Identity Federation. A federation rule maps a workload's identity token to a service account and grants one `oauth_scope`. An issuer is the registered identity provider that backs a rule. Automation handles most rules, with the exceptions below.

**What automation can change.** Our tooling holds an `org:admin` token, which works with the Admin API for organization members, invites, workspaces, and API keys. Its authority over federation is narrower. It can create or modify only rules scoped to `workspace:developer` or `workspace:inference`, and it cannot update an issuer that backs a rule with any other scope.

**Flagged messages.** The scope `flagged_messages:read` opens the Safety Cases API endpoint that reads a flagged message from any workspace in the organization. An organization admin must create that rule in the Claude Console. Afterward, only an organization admin can edit it or change its issuer's signing keys.

**Roles.** Every service account has an `organization_role` of `developer` or `admin`, and the role determines which scopes a rule targeting it can grant. Both `flagged_messages:read` and `org:admin` rules need an account with the `admin` role, so check the role before you create either one.

**Tunnels.** Rules for the MCP tunnels API use `workspace:manage_tunnels`. That scope lets a token create, list, get, and archive tunnels, register and archive CA certificates, and reveal and rotate the tunnel token. It falls outside the two scopes our `org:admin` tooling can manage. The Console's create-tunnel modal window locks this scope when you create a rule from it.